**I've never used a plugin like this. With the Celayix one for Claude, do I have to learn some query language, or can I just type what I want?**

You can type ordinary questions. The Celayix plugin in the Claude marketplace connects your LLM (the language model you talk to) to the hosted Celayix MCP server, which is the service that exposes Celayix workforce data to the model as tools. Once that connection is in place, you ask in plain language. Celayix gives two examples: "show shifts for next week" and "who are our active customers?". The first draws on shift data and the second on customer data, both of which the plugin covers along with employees, sites, services, time off and qualifications.